# Worked example: a first connectivity check against the Claude API

Mara has joined a team that plans to build a feature on the Claude API. Before writing that feature, she wants proof that she can connect to the API from code. She follows the programmatic check, which runs from creating a key, to making a test request, to verifying the request's success.

Her first thought is to skip straight to sending something. That would not work, since requests to the Claude API call for a valid API key, even when their only purpose is testing. She logs in to her Claude Console account and creates a key.

Next she needs something to send. Rather than design a request herself, Mara opens Anthropic's Getting started documentation, finds the example request there, and uses it as her test. She runs it with the key she just created.

A colleague asks whether she is done now that the request has been sent. Mara says that one step remains, which is checking that the request succeeded. She reads the status code on the response, looks through the response body, and checks whether any error messages appeared. The result shows success, so she reports to the team that her connection to the Claude API is verified and begins work on the feature.